# Design note: how far a Claude Approvals policy should lean on a classifier

**Context.** We use Claude Approvals (public beta, Team and Enterprise plans) and want a custom classifier, `repo/change_risk`, to lower the number of approvers on low-risk pull requests. Rules live in `.claude/approvals.yml`. Each has its own `verdict`, can have its own `if` condition, and can have overrides that pick another verdict.

**What feeds the answer.** A run can read the pull request's title, description, commit messages, diff, changed files, labels, author, approvals, and required reviewers. It also reads its earlier runs, our policy files, and the files under `.claude/classifiers/`, plus parts of the review threads if `tools` lists `findings`.

**Decision 1: paths that matter get a rule with no classifier.** Some of that input is text from the pull request's author, and it can try to steer the answer. On those paths we ask for a person in a rule that reads no classifier.

**Decision 2: the comparison goes in an override.** A run can end without an answer, and the condition then normally reads `error` or `incomplete`. If `"repo/change_risk = low"` sits in the rule's own `if`, the **Claude Approvals** check fails with **A classifier had no result**, and no override can supply a different verdict. If it sits in an override, the rule's own `verdict` stands, so we make that verdict the stricter one.

**Decision 3: order the overrides.** Where a missing answer should get a verdict of its own, an override on `= error` or `= incomplete` goes above the overrides that read the answer.